Dmitri handles vendor agreements for a logistics startup. He pastes a contract into a prompt with the words "summarize this," and Claude returns a tidy overview that says little about which clauses could hurt the company.

Role prompting fits this problem: the prompt tells Claude what professional position to take. According to the evaluation in the Claude Cookbook guide on retrieval augmented generation, published July 2, 2024 in the Claude 3 era, using XML tags to give Claude a specific role context, such as General Counsel, helps it catch critical legal issues and risks in contract analysis that it might otherwise miss. The role supplies context that a bare request lacks.

Dmitri rewrites his prompt so that XML tags set out the role context, casting Claude as the company's General Counsel, and then asks for an analysis of the contract's legal issues and risks.